A person must approve each tool call, every step needs logging in your own format, or a tool should run only under certain conditions. These three needs (human-in-the-loop approval, custom logging, conditional execution) are the ones for which Anthropic points Claude API developers away from the beta SDK tool runner and toward a manual agentic loop. Developers who stay on the runner for approval can gate inside the tool's run function and return a "user declined" result, which works in every SDK.